**Our product got approved under two offering types in Anthropic's Cyber Defender Program. I assume we pick one set of rules? And does a new version apply overnight?**

You can't pick one set. Under the Anthropic Cyber Defender Program Requirements (version 1.0, effective November 16, 2026), your Offering Approval names the type of Program Offering, the Program Models and the Access Tiers, and you must meet and maintain every requirement matching them. An offering approved under more than one type follows each applicable section.

Updates don't necessarily take effect overnight. Anthropic may update the requirements under Section 9(b) of the Anthropic Cyber Defender Partner Addendum, and each version states its effective date. The prior version keeps applying to your offering during any transition period provided under Section 9(b), unless the update notice states otherwise.